**We've already got an agent running on AWS, and most of my week goes to figuring out why it misbehaves. Am I right that the AWS Agents plugin goes beyond setup and helps with logs and testing too?**

You are right. According to its listing in the Claude plugin marketplace, the AWS Agents plugin includes skills for debugging traces and logs, for observability and for evaluation, which are the areas closest to your problem. It also has skills for agent memory and for policies, specifically Cedar policies. These sit alongside its scaffolding skills for Amazon Bedrock AgentCore, because the plugin is meant for operating AI agents on AWS as well as building and deploying them.